**Q: Every time a new AI model launches, I look at its published scores to decide whether to switch. Isn't that enough?**

Those numbers tell you less than you might expect. The Claude Academy course AI Fluency for Scientists (beta) points out that new models come out often and their public scores say little about your own work.

It recommends building your own benchmark, a repeatable way to measure whether AI is getting better at the tasks you care about. The one you build in the course has five tasks. When a new model comes out, the benchmark lets you tell in minutes whether it is better at your work. The course also has you decide in advance what you will do when it is.